An infrastructure planner is sizing a host and asks how much buffered traffic a network proxy might keep in memory when many transfers run together. For srt-proxy, the standalone proxy of Anthropic's Sandbox Runtime, there is a global cap and a per-connection one. Buffered request bodies and response queues across all connections are limited to 256 MiB together. Each connection may have 1 MiB queued for the client. The per-connection bound on request bodies depends on the JavaScript runtime: under Bun it is 4 MiB of request body, while under Node the runtime's own backpressure bounds it. These values are fixed in srt-proxy, so the planner cannot raise or lower them.